Code that sets `budget_tokens` by hand is using the manual thinking mode of earlier Claude models, which is named extended thinking. Code that only sets the effort parameter, or relies on its default, and lets the model choose how much to think is using the other approach. On Claude Mythos 5.1, for example, that approach is always on and effort defaults to `high` on the Claude API. Its name is adaptive thinking.